A chat product may let people go back and fix a typo in a question they asked five turns ago. On the Claude Messages API, such a change can leave the thinking blocks after that point invalid. Those blocks are how Claude's reasoning gets passed between turns. The same can happen when the app alters its tool definitions or rewords the system prompt mid-conversation. This hazard is known as edited history, and preserved thinking is the topic that identifies the safe edits.